The current Claude tokenizer was introduced with Claude Opus 4.7. With it, 1M tokens corresponds to roughly 555k words or 2.5M Unicode characters. Models released before Claude Opus 4.7 fit about 750k words into 1M tokens, so an equal token count holds fewer words on the current tokenizer than on those earlier models.